MCP tool conversion is built into the seven Claude SDKs that have the tool runner, the beta helper that executes tools and returns their results to Claude in a loop. The SDK turns the tools of an MCP server into runner tools, which the runner then executes when Claude calls them. Python, TypeScript, Java, Go, Ruby, PHP and C# all include it, so the bridge between the server and the runner is code you should not write yourself.